**Migrating users who changed computers with an export**

Scheduled tasks, projects without sessions, and accepted project instructions can fail to reach Claude Enterprise for one group of people: users who carried their work to a new computer through a Claude Desktop export. Older releases of the app don't migrate those parts of the export. Admins moving Claude Desktop off a cloud provider should therefore update each such new computer before they change the configuration, bringing it to Claude Desktop 5.11492.0 or later.